The cost table that Anthropic provides for legal summarization assigns Claude Opus 5.5 and Claude Haiku 5.5 the same input, 108,000 tokens for each 300,000-character agreement. Output, with thinking counted, is where they part: 6,200 tokens per summary on Opus 5.5 and 3,100 on Haiku 5.5. Across 1,000 agreements, input accounts for most of the bill, at $432.00 USD of the $556.00 USD Opus 5.5 total and $54.00 USD of the $61.75 USD Haiku 5.5 total. The Haiku amounts use its long-prompt prices for prompts above 100,000 tokens.